**I've looked at a fair number of data plugins, and I assumed the company lookup tools in the CB Insights plugin for Claude would stop at profiles and funding. Is there more?**

There is more. The CB Insights listing in the Claude marketplace does include `get_company_profile` and `get_company_funding`, but they are two of twelve tools whose names begin with `get_company_`. The full set is:

```
get_company_acquisitions
get_company_competitors
get_company_exits
get_company_funding
get_company_investments
get_company_investors
get_company_markets
get_company_news
get_company_outlook
get_company_profile
get_company_relationships
get_company_revenue
```

Investments and investors appear as separate tools, as do acquisitions and exits. These twelve sit alongside `api_chatcbi`, `api_rag` and `company_advanced_search`, which brings the plugin's listed total to 15.